**"Not approved" appeared while our request was still open**

*Q: Two connectors had a review request open for sign-up from your connector. Today one reads Not approved and the other reads Test link only. Should I assume that Anthropic rejected them?*

Not yet. First find out whether anyone changed your OAuth app in a way that started an app review. That event cancels an open connector review request, and the connectors in it go back to **Test link only** or **Not approved**, which matches what you see. If that's the cause, let the app's review finish and then request the connector review again.

For context, sign-up from your connector is the beta feature that offers **Continue with Claude** in a dialog box when someone adds your connector in Claude.